To print Claude's text and tool calls message by message during a tool conversation, a Go program ranges over the runner's messages and inspects their content blocks. In the Anthropic Go SDK, an `anthropic.BetaToolUseBlock` exposes the tool call through `Name` and `Input`, and an `anthropic.BetaTextBlock` exposes its `Text`.

```go
for message, err := range runner.All(ctx) {
	if err != nil {
		log.Fatal(err)
	}
	for _, block := range message.Content {
		switch b := block.AsAny().(type) {
		case anthropic.BetaToolUseBlock:
			fmt.Println(b.Name, b.Input)
		case anthropic.BetaTextBlock:
			fmt.Println(b.Text)
		}
	}
}
```

The variable `runner` is a `BetaToolRunner`, which automates the loop between Claude and your tools, and the method supplying each message is `All()`.